**Q: A teammate told me that "beta" on the Claude API just means early access to something finished, so it will behave like the regular API. Is that accurate?**

Not quite. A beta header, sent as `anthropic-beta`, opens up experimental features and new model capabilities before they become part of the standard Claude API. Because they are experimental, four things can differ from what you are used to. A beta feature may receive breaking changes, though these come with notice. It may be deprecated or removed altogether. Its rate limits or pricing may differ, and it may not be available in all regions. So the early access part is right, but a beta feature isn't guaranteed to stay as it is or to stay at all.